Thinking blocks produced by Claude Haiku 5.5 are bound to an account. A thinking block is the content block in a Claude API Messages response that carries the model's reasoning, and it works only in the account that produced it or in an account linked to that one. If any other account includes such a block in a request, the API removes the block before the model receives the input. The request still succeeds, but Claude Haiku 5.5 answers without the reasoning that the block held.